**Q: Two of our admins might update the same Claude Tag Bundle's repos at nearly the same time. Do the changes get merged?**

The later update wins. That is how the Claude API's beta Update Bundle Repositories endpoint settles two updates to one Bundle. Because every list in the body is a whole replacement, a list sent in the second request overwrites what the first request put there.

For example, if one admin posts `"repositories": ["acme/api"]` and another then posts `"repositories": ["acme-labs/*"]`, the write list ends up as the second admin sent it. A list that the later request omits stays unchanged by that request.